**Loading instructions from an added directory**

If you give Claude Code an extra directory with `--add-dir` and also want Claude to receive that directory's memory files, such as its CLAUDE.md, you have to opt in through an environment variable. There are two ways to set it. An entry in the `env` block of `~/.claude/settings.json` turns it on for all sessions, while an inline assignment in Bash or Zsh covers a single launch. The variable is `CLAUDE_CODE_ADDITIONAL_DIRECTORIES_CLAUDE_MD`, shown here inline:

```bash
CLAUDE_CODE_ADDITIONAL_DIRECTORIES_CLAUDE_MD=1 claude --add-dir ../shared-config
```